**We've set up an external key config through the Claude API, and I'd like to check it against our KMS. Is there a call for that?**

The Claude API has a dedicated operation for it, Validate External Key. It validates an external key config against the customer's KMS (key management service). Send a POST to the config's path with `/validate` appended:

```
POST /v1/organizations/external_keys/{external_key_id}/validate
```

Replace `{external_key_id}` with the ID of the config that you want checked. Keep the `/validate` suffix on the path, because a POST to `/v1/organizations/external_keys/{external_key_id}` without it is Update External Key, the operation that partially updates a config.